Two colleagues at a mapping company are preparing different things for Claude users. Aiko has one remote server already running. Ben has a couple of servers along with several skills, and he wants to ship them together. Both wonder how to hand in their work. The Claude directory submission portal, announced by Anthropic on September 25, 2026 and open to developers on paid Claude plans, has a path for each. Aiko uses the single MCP connector path, in which the developer points to a remote MCP server. Ben uses the plugin bundle path: he combines his MCP servers and skills, hosts them on GitHub, and submits the repo. Whichever of the two a developer picks, the portal guides the plugin from submission to launch.